Performance vs. benchmark, target allocation and drift are figures that an advisor preparing a client review will not get from the firm that holds the accounts. That firm is the legal record of the accounts' contents and calculates nothing beyond it. This is how `/pre-meeting`, the meeting-prep skill in Anthropic's Claude for Financial Advisors plugin, characterizes the custodian, with Schwab as its example.